**Retrieve a Message Batch on Google Cloud (Anthropic managed)**

Google Cloud (Anthropic managed) exposes the Claude API's Retrieve a Message Batch endpoint (beta reference) at `claude.googleapis.com`. The URL path contains the project, the location `global` and the workspace ID, followed by `/invoke/v1/messages/batches/` and the batch ID. The bearer token comes from `gcloud auth application-default print-access-token`.

```bash
curl https://claude.googleapis.com/v1/projects/$ANTHROPIC_GOOGLE_CLOUD_PROJECT/locations/global/workspaces/$ANTHROPIC_GOOGLE_CLOUD_WORKSPACE_ID/invoke/v1/messages/batches/$MESSAGE_BATCH_ID \
    -H 'anthropic-version: 2026-10-21' \
    -H "Authorization: Bearer $(gcloud auth application-default print-access-token)"
```